Marta, a data engineer, uses Claude Code in her terminal every day but can't find a way to run sessions on the web or schedule jobs in the cloud. Her Claude Enterprise organization has the "Claude Code and Cowork (local mode)" HIPAA configuration.

Under that configuration, the Business Associate Agreement (BAA) with Anthropic covers chat, Claude Code (local mode: the terminal and the Code tab of Claude Desktop) and Cowork (local mode: Cowork in Claude Desktop). Unified Claude (chat and Cowork combined), Claude Code cloud sessions, scheduled tasks in the cloud, Remote Control and Cowork in the cloud are not available.

What Marta wants comes with the unified HIPAA configuration, which only the Primary Owner can apply. It adds BAA coverage for unified Claude, cloud sessions, cloud scheduled tasks and Remote Control, each once an Owner turns it on. Cowork in the cloud stays unavailable.